**Telling a stable MCP tool list from a volatile one**

One Model Context Protocol server alters its tool list every second, and another alters it once a day. To a client that only listens for change notifications, nothing distinguishes the two, since notifications report that a change happened and say nothing about stability. An explicit hint about how long a response stays fresh supplies the missing information. That hint is the TTL, short for time-to-live, proposed in SEP-2549 ("TTL for List Results", created 2026-04-09).